**Resize an image before Claude sees it, not afterward**

Shrinking a stored image in turn two when the conversation reaches turn twenty changes history that preserved `thinking` blocks are verified against on the Claude API. So does deleting an old document or leaving a placeholder in its spot. Downscaling belongs at ingestion. Images produced by a tool belong in that tool's `tool_result`, where context editing on the server is able to clear them later. A `file_id` is reserved for bytes that would otherwise drift. Retroactive media changes are reported as `media_stripped`, with kind `blocks_removed` or `blocks_modified`.